**The Spreadsheet Workflow of the xlsx Skill**

The `excel-demo` folder of the GitHub repository anthropics/claude-agent-sdk-demos contains an Excel-specialized agent, and that agent has a skill named xlsx. The skill's `SKILL.md` file gives Claude instructions for working with spreadsheets, including a common workflow of six steps.

Claude first chooses a tool: pandas for data, or openpyxl for formulas and formatting. It then creates a new workbook or loads an existing one, modifies the data, formulas and formatting, and saves the file. The fifth step is to recalculate the formulas with `python recalc.py output.xlsx`, and the skill marks this step as mandatory whenever formulas are used. The last step is to verify the result and fix any errors.

Recalculation is needed because of how openpyxl treats formulas. The library preserves them but does not evaluate them, so a file that it creates or modifies holds each formula as a string with no calculated value. The skill supplies the script `recalc.py` to compute those values:

```bash
python recalc.py <excel_file> [timeout_seconds]
```

The script relies on LibreOffice and sets up a LibreOffice macro automatically the first time it runs. It recalculates every formula in every sheet, scans all cells for Excel errors, and returns JSON with the locations and counts of those errors. It works on both Linux and macOS.

For the final step, the skill names four common errors to fix. `#REF!` indicates an invalid cell reference, and `#DIV/0!` indicates division by zero. `#VALUE!` means that a formula received the wrong data type, and `#NAME?` means that a formula name was not recognized.